**Making the sign-in source visible in the code**

The lead developer of a birdwatching journal app wants anyone reading the Python worker to see exactly how it authenticates from its EKS pod, with every input spelled out at the point where the client is built.

Workload Identity Federation (WIF) supports this in the Anthropic Python SDK. `IdentityTokenFile` points at the projected service-account token, and `WorkloadIdentityCredentials` pairs it with the federation IDs:

```python
import os

import anthropic
from anthropic import IdentityTokenFile, WorkloadIdentityCredentials

client = anthropic.Anthropic(
    credentials=WorkloadIdentityCredentials(
        identity_token_provider=IdentityTokenFile(
            "/var/run/secrets/anthropic.com/token"
        ),
        federation_rule_id=os.environ["ANTHROPIC_FEDERATION_RULE_ID"],
        organization_id=os.environ["ANTHROPIC_ORGANIZATION_ID"],
        service_account_id=os.environ["ANTHROPIC_SERVICE_ACCOUNT_ID"],
        workspace_id=os.environ.get("ANTHROPIC_WORKSPACE_ID"),
    ),
)

message = client.messages.create(
    model="claude-opus-5-6",
    max_tokens=1024,
    messages=[{"role": "user", "content": "Tidy up these field notes."}],
)
```

The path must be where the Pod spec mounts the token. The SDK takes its identity token from that file and performs both the exchange and the refresh, so the worker's own logic begins at `client.messages.create(...)`.